A translator tries to hand a long batch job to Claude on her Debian 12 laptop and gets a message about a missing requirement. She installs what it asks for, switches back to the still-open window, and the message is unchanged.

She is using Cowork, the part of the Claude desktop app meant for longer agentic work. On Linux, where the app is in beta, Cowork runs tasks in a virtual machine that the app hosts with QEMU and KVM. The app checks Cowork's requirements only once, at launch, so a fix made while it is running goes unnoticed. The procedure is to meet the requirement that the message names and then restart the app. If the fix was joining the `kvm` group, she also has to log out and back in.